The Feedback written by agents in the Claude Cookbook "Tool evaluation" sample report (September 2025, agent loop configured with `claude-sonnet-4-6`) covers error messages as well as descriptions. On the mortgage task, the agent recommended that the example `calculator` tool provide error messages that explain why an operation failed and suggest alternatives. Opinions on the existing messages varied by task: the agent on the quadratic equation task found them helpful in identifying its syntax issues.